**Which imports do I need for Claude Files API code in Java?**

*I'm new to the Anthropic Java SDK. I found the upload classes, but I can't find `DocumentBlockParam` next to them. Where does it live?*

The classes sit in two packages. `FileMetadata` (what an upload returns) and `FileUploadParams` (what you pass to the upload) come from `com.anthropic.models.files`. `DocumentBlockParam`, the block that references an uploaded file from a message, comes from `com.anthropic.models.messages`.

```java
import com.anthropic.models.files.FileMetadata;
import com.anthropic.models.files.FileUploadParams;
import com.anthropic.models.messages.DocumentBlockParam;
```

These imports go with the non-beta Files API under `client.files()`, which takes no beta header and needs Java SDK 2.56.0 or later.